**Scope of procedure-coding**

The `procedure-coding` skill in Anthropic's Claude for Healthcare plugin covers these areas, according to its README: E/M (evaluation and management), procedures and surgery, lab and pathology, imaging, and medicine services. On the HCPCS Level II side it covers supplies, devices, observation services and screening services. CPT Category II tracking codes are also in scope, with a condition: they are gated to a quality-reporting context.